**I run DevOps for our company. Is there a way to give Claude Code the same instructions for every developer, without relying on each repo?**

Yes, use the managed policy CLAUDE.md. CLAUDE.md files are markdown instructions that Claude Code reads at the start of every session, and the managed policy file is the organization-wide one, managed by IT/DevOps and shared with all users in the organization. It is intended for company coding standards, security policies and compliance requirements. Its location depends on the operating system:

- macOS: `/Library/Application Support/ClaudeCode/CLAUDE.md`
- Linux and WSL: `/etc/claude-code/CLAUDE.md`
- Windows: `C:\Program Files\ClaudeCode\CLAUDE.md`

It loads first, ahead of user, project and local instructions. Like other CLAUDE.md files, it is context and not enforced configuration; a PreToolUse hook is what blocks an action outright.